`connection-change` is the Session-category event of the Zoom Video SDK for Web, and it fires whenever the connection state changes. The event-handling guide in the partner-built Zoom plugin (Anthropic's knowledge-work-plugins repository) says to always handle it, calling it essential for detecting disconnects. The payload carries a `state` and a `reason`, and the guide's example covers the states `'Connected'`, `'Reconnecting'`, `'Closed'` and `'Fail'`.

```javascript
client.on('connection-change', (payload) => {
  const { state, reason } = payload;
  console.log('Connection:', state, reason);
});
```